An event-planning tool makes every new user click a confirmation email. Its developer wants to skip that step where the address is already known to be good, and asks which Claude account logins count.

Signing in with Claude (a Beta Service) reports this in the ID token, the signed JWT returned at sign-in. When the request includes the `email` scope, `email_verified` is `true` if the person signed in to Claude in one of three ways:

* With Google, where Google reports the address as verified.
* With their organization's single sign-on (SSO), where the address is on one of that organization's verified domains.
* With a sign-in link or code that Anthropic emailed to the address and the person used.

The tool can skip its confirmation email when the claim is `true`. If it is absent at sign-in, the address counts as unverified.